**Q: Which Claude models does client-side fallback support? I need exact IDs.**

Client-side fallback, the beta SDK middleware that retries a refused Messages API request on the next model in your list, supports twelve models:

- Fable: `claude-fable-5-2`, `claude-fable-5-1`, `claude-fable-5`
- Mythos: `claude-mythos-5-2`, `claude-mythos-5-1`, `claude-mythos-5`
- Opus: `claude-opus-5-6`, `claude-opus-5-5`, `claude-opus-5`
- Sonnet: `claude-sonnet-5-6`, `claude-sonnet-5-5`
- Haiku: `claude-haiku-5-5`

Fable, Mythos, and Opus each have three supported versions, Sonnet has two, and Haiku has one. As an example of typical use, a request sent to `claude-opus-5-5` through the SDK's beta Messages method can be set to fall back to `claude-opus-4-8`.